**My stored Access Transparency checkpoint has tree size 0, and the consistency call rejects `from=0`. Am I stuck?**

You can skip the call. In the Access Transparency transparency log (beta), a consistency proof shows that the current log extends an earlier checkpoint, which is a signed commitment to the entries so far. A checkpoint of size 0 describes the empty log, and any log extends the empty one, so nothing needs proving.

The Compliance API's consistency endpoint requires `from` to be at least 1, which explains the `400`. Have your verifier special-case size 0 and adopt the latest checkpoint directly.